A founder whose company has spent years developing its own agent technology hesitates to adopt an outside toolkit, worried it would mean throwing that work away.

Zencoder faced the same position. It had been building AI agents for years and had deep expertise in agent development. According to Anthropic's case study, the Claude Code SDK complemented Zencoder's existing capabilities rather than replacing them. Founder Andrew Filev described the arrangement: "The SDK enabled us to rapidly add Claude Code alongside our own agent core to deliver an incredibly powerful setup with best-in-class capabilities across all layers." The division of labor let Zencoder keep its attention on its strengths. In Filev's words, "We could focus on what we do best, building exceptional developer experiences and tool integrations, while leveraging Claude's inference power for the agentic core."